**Q: I'm new to the Ramp Data plugin for Claude and want to start from categories before looking at single vendors. Which tools deal with categories?**

Three tools in the Ramp Data MCP are named for categories:

- `ramp_rate_list_categories`
- `ramp_rate_get_category_summary`
- `ramp_rate_get_category_vendors`

All three belong to Ramp Rate, the part of Ramp Data that covers vendor adoption, pricing, and switching trends, and each carries the `ramp_rate_` prefix. They make up half of the six Ramp Rate tools. The first name uses the plural `categories` with the verb `list`, while the other two use the singular `category` with the verb `get`. The Ramp Data MCP is how Claude users access Ramp Data.